A backend developer named Wen wrote a hook that calls the company's model gateway. After a Claude Code update, the hook runs but finds no address to call, even though Claude Code's own requests still reach the gateway.

The cause is how Claude Code treats helper programs while a developer is signed in to an organization managed in the Enterprise Admin Console. Hooks, MCP servers, and credential helpers don't get the gateway address set in the console. They also don't get a base URL that isn't the cloud provider's own service address. They receive the address that the computer's managed settings or the developer set, or no address at all. Versions before 2.1.336 give these programs the gateway's address, which is why Wen's hook used to work.

The fix belongs to the administrator: set the address in the managed `env`, for example as `ANTHROPIC_BASE_URL` for a gateway.